**Questions and answers: Claude Code hook events for permissions, input requests, and display**

*Which event fires when a tool call is waiting on a permission decision?*
`PermissionRequest` fires whenever a tool call needs that decision.

*How does `PermissionDenied` differ?*
It is specific to auto mode and fires when auto mode denies a tool call. Denials that come without a classifier verdict trigger it too.

*Can a hook let the model try a denied call again?*
Yes, with one limit. A `PermissionDenied` handler that returns JSON containing `hookSpecificOutput.retry: true` tells the model that a retry is allowed. In cases where the classifier gave no verdict, Claude Code disregards `retry`.

*What fires when an MCP server asks the user for something in the middle of a tool call?*
Such a request for user input is an elicitation, and it triggers `Elicitation`. After the user answers, `ElicitationResult` fires, and it does so before the response goes back to the server. Both events sit inside MCP tool execution.

*Is there an event for notifications?*
`Notification` fires when Claude Code sends one.

*Can a hook run while Claude's reply is appearing on screen?*
`MessageDisplay` runs while assistant message text is displayed as it streams. It is a display-only event.